**How do I see which of my running Claude Code sessions is waiting on me?**

*Several sessions going in the background. Want one place to check them.*

Use agent view. It is a screen in Claude Code where you start background sessions and see which of them need your input. A background session is one that keeps running with no terminal attached, so you can leave it and return later.

Open agent view from your shell:

```
claude agents
```

From that screen you can launch new background work and spot the sessions that are waiting for a response from you. Note the feature's status: agent view is in research preview.